To take a TRES Finance user from a list of ledger-versus-on-chain mismatches to resolved entries, Claude works through a dashboard and pasted prompts. The date is settled first, along with any asset filter; gap data is then fetched and combined with fiat and on-chain balances. The resulting HTML page offers Plug and Auto-fill buttons on each row, which copy a prompt that Claude acts on after the user pastes it in the chat. When the user has finished, a data collect is the last step. This workflow belongs to `tres-recon-gaps`, a skill in the TRES Finance plugin for Claude Code.